**A typo that returns no rows and no error**

Missing rows in a Claude usage or cost report can come from a mistyped filter value. Code that relied on the legacy Usage and Cost API to reject unknown API key or workspace IDs loses that check after migration, since such IDs now just fail to match. A misspelled model name in `models[]` passes just as quietly. This is how the beta Usage and Cost Analytics API treats its filters, each of which accepts a list of at most 100 values.